A consultant named Rosa works on two client repositories in one afternoon. Each directory's settings enable different Claude Code plugins, and those plugins bundle MCP (Model Context Protocol) servers: one for the first client's issue tracker, another for the second client's analytics. She has been quitting and relaunching Claude Code to get the right tools.

On Claude Code v2.1.246 or later, moving the session with `/cd` handles the switch. Claude Code connects the MCP servers of plugins that the new directory's settings enable, and it disconnects the servers of plugins that are no longer enabled. One case is skipped: plugins that need an install. If the second repository enables a plugin that Rosa hasn't installed, `/cd` won't bring up its servers. She should confirm that she runs v2.1.246 or later before relying on this behavior.